**Handover memo: narration in the inventory agent (Claude Sonnet 5.5)**

You are inheriting the agent that reconciles warehouse counts, so here is how its status messages work.

The agent runs on Claude Sonnet 5.5 through the Claude API. Staff see progress updates, which are notes that Claude writes in a `thinking` block right before a tool call. We use `type: "between_tools"`, which on Claude Sonnet 5.5 returns update text with no beta and produces no reasoning blocks. The other route is `display: "updates"`, which needs the `thinking-display-updates-2026-08-18` beta.

Reconciliation jobs involve long chains of tool calls, where Claude Sonnet 5.5 writes fewer updates. Higher effort has the same effect. We respond in two layers.

**Layer one is the system prompt.** It contains a sentence asking Claude to say what it has checked and what comes next. Putting the request there is a documented way to get updates in situations where Claude would otherwise write fewer. Please keep that sentence when you edit the prompt.

**Layer two is a mid-task reminder.** It follows the example "Reminding a quiet agent to send progress updates," which pairs a counter with a message:

1. The loop counts tool-calling steps in which Claude stayed silent.
2. When the count reaches a limit that we chose ourselves, the application sends a turn-scoped system message requesting an update.

This lets us nudge an agent that has fallen silent partway through a job.

Two cautions apply. On Claude Sonnet 5.5, notes longer than a sentence or two are progress updates, while shorter remarks stay `text` blocks, so decide deliberately whether a short remark counts as silence. Each note also counts toward `usage.output_tokens` at its full length, even though the text that staff see is a summary.